**Async tools on the Claude Messages API: the basic mechanism**

An ordinary tool turn on the Messages API is held up by its slowest member. If Claude calls three tools and one of them needs several minutes, Claude receives none of the three results until that one returns. Async tools remove the delay. The application answers the slow call at once with a placeholder, Claude continues, and the real result follows when it exists. In the meantime Claude can call the application's other tools, tell the user what is happening, and answer the user's next message.

The placeholder is a `tool_result` block whose `status` is `"running"`:

```json
{ "type": "tool_result", "tool_use_id": "toolu_01", "content": "Started job 12. The tests are still running.", "status": "running" }
```

Later, the application sends a second `tool_result` block with the same `tool_use_id`, this time carrying the outcome. The tool's definition, meaning its name, description and input schema, stays exactly as it was. A call becomes async because of how the application answers it.

One addition to the request is required: the wait tool must be declared in `tools`.

```json
{ "type": "wait_20261101", "name": "wait" }
```

Claude calls `wait` when it has nothing left to do or say until a result arrives. That call goes to the application like any other tool call, and the application answers it. The pause therefore takes place in the application's code and not inside the API.